CloudTrail logs in the customer's AWS account make Anthropic's access auditable when an Amazon S3 bucket serves as customer-owned storage for Enterprise Frontier Safeguards (EFS, beta). Anthropic's access to the bucket comes from roles that the customer created, and each time Anthropic assumes one of those roles, the account's logs record it. The customer can look for Anthropic's calls in AWS CloudTrail.